**Can I skip configuring the project and let my Google credentials supply it? It'd be one less setting to ship.**

Sometimes. The SDK client for Claude Models on Google Cloud (Anthropic managed), which is in beta, does fall back to the project that Application Default Credentials (ADC) reports, but only last, and only when the credential type carries a project. The full order is:

1. A value passed at client creation
2. `ANTHROPIC_GOOGLE_CLOUD_PROJECT`
3. `GOOGLE_CLOUD_PROJECT`
4. The project ADC reports

To avoid depending on the credential type, pass it yourself. In Python:

```python
from anthropic import AnthropicGoogleCloud

client = AnthropicGoogleCloud(project="my-project-id")
```

The option is `Project` in Go, `.project()` in Java and Rust, and `GoogleCloudClientOptions.Project` in C#.